A makerspace wants a Claude agent to check laser-cutter reservations on an internal MCP server. One volunteer is happy to paste secrets into a config store, and another would rather have the deployment obtain everything itself.

MCP tunnels on Claude Platform, in research preview, support both preferences as credential-provisioning modes. The difference is who handles the tunnel token and the CA certificate for the tunnel stack, the software running inside the network.

With programmatic access, the recommended mode, the stack fetches the token, then generates and registers a CA certificate automatically. It relies on Workload Identity Federation.

In manual mode, a person gets the tunnel token after creating the tunnel, generates and registers a CA certificate, and supplies the token and the server certificate to the stack as secrets. Manual mode is fully supported.